Part 1 of the cold-start interview in Anthropic's ip-legal plugin (claude-for-legal repository) covers the practice-area mix, takes 1-2 minutes, and asks what the user's company does. The skill calls this "the single most important context," because the playbooks of a SaaS vendor, a hardware distributor and a services firm are completely different. The user can paste a link to the company website, "about" page, Wikipedia article or latest 10-K, or give one sentence on what they sell, to whom, and how. A private-practice firm answers for the clients it does most of its IP work for.